A manufacturing engineer is looking at a quote for a new part. Some operations have an established routing, while one was worked out from the part's geometry. She wants to know how each operation's hours get assigned to a place on the shop floor.

Anthropic's Claude for Manufacturing plugin handles both cases in the date check of its quote-build skill. Work centres come from the routing. For a geometry-derived operation, they come from the machine class to work centre map held in the Plant context. The assignment matters because the check totals setup plus run hours by work centre, then compares them with what is already loaded on those same work centres between now and the requested date. Both kinds of operation on her quote end up against a work centre whose load can be checked.